**I added `inline-tools-2026-09-15` to the compaction call only, since that's where the summary gets made. Can regular requests skip it?**

They can't. The compaction request needs that beta header so the returned compaction block records, in a `tool_changes` field, the tool changes made by mid-conversation system messages (`role: "system"` entries in `messages`) among the summarized turns. The same header must also go on every request that includes the block.

So a Claude API conversation that relies on carried-over tool changes sends `inline-tools-2026-09-15` on the compaction call and on each later call containing the block, and passes the block back unmodified. Compaction itself is in beta under `compact-2026-09-04`. Only tool changes carry over this way; text instructions and per-message effort levels from summarized system messages have to be stated again.